**Q: Does the `/architecture` skill in Anthropic's Engineering plugin just give pros and cons for each alternative? That's been my assumption.**

Pros and cons are there, but they come after a table. In the Options Considered section of the skill's Architecture Decision Record (ADR) template, each option is first assessed on four dimensions: complexity (rated Low, Med or High), cost, scalability and team familiarity.

```markdown
### Option A: [Name]
| Dimension | Assessment |
|---|---|
| Complexity | [Low/Med/High] |
| Cost | [Assessment] |
| Scalability | [Assessment] |
| Team familiarity | [Assessment] |

**Pros:** [List]
**Cons:** [List]
```

Option B is marked "[Same format]" in the template, so every option gets the identical table and lists. The Engineering plugin is in the anthropics/knowledge-work-plugins repository.